Earlier turns of a long research conversation may have been compressed or summarized, which is why recollection is ruled out as an input when Claude writes an S&P Global earnings preview. Figures, quotations, source URLs and references to MCP function calls all have to be drawn from the intermediate files saved during research and calculation. Anything that those files lack stays out of the HTML. This file-only rule appears in Phase 7 of `earnings-preview-single`, in the anthropics/financial-services repository.